Midway through the year, a portfolio operations manager needs to know which of the fund's companies are running away from the plans they committed to, and what the gaps look like for the fund as a whole.

The Chronograph GP plugin for Claude, made for general partner teams in private capital, includes a component for this called `chronograph-budget-vs-actuals-variance`. It takes each portfolio company's operating actuals and compares them against budget or plan. From that comparison it computes variances, the differences between what happened and what was planned. It then flags the companies that are off plan and rolls the results up to the fund. The numbers come from Chronograph company metrics. The manager therefore gets both levels of the answer from one component: the individual companies that need attention and the fund-level total.